Two questions come up in code review for a dental-office scheduling tester. Does the driver still need its own guard for an action that was switched off? And why does this Python line fail with a configuration error?

```python
browser = MyBrowser(backend, configs={"read_console": {"enabled": True}})
```

Both answers follow from how the beta browser toolset in the Claude Python and TypeScript SDKs handles `configs`, the per-member settings passed to a driver.

No guard is needed. When Claude calls a disabled member, the SDK refuses the call before any driver code runs.

The error appears because `MyBrowser` has no `read_console` implementation, and enabling a member that the class doesn't implement is a configuration error. Implement `read_console` in the driver, then enable it. One exception exists: a class that overrides `execute` avoids this error, because the SDK then counts every member as implemented.